**Does picking Claude Fable 5.1 or Fable 5 lock me into one AWS service if I want paused turns to be resumable?**

No, both models leave all three AWS routes open. Claude Fable 5.1 and Claude Fable 5 support Resumable Messages, the beta that continues a paused turn with a resumption token, on these platforms:

- **Amazon Bedrock**, outside AWS GovCloud.
- **Amazon Bedrock (bedrock-runtime)**, through InvokeModel only (not Converse), and outside AWS GovCloud.
- **Claude Platform on AWS**.

Check again before moving to Claude Fable 5.2, since that model is listed on bedrock-runtime and Claude Platform on AWS but not on Amazon Bedrock.